**Launch stage exit criteria in Anthropic's Founder's Playbook: what are they?**

There are three. Anthropic's Founder's Playbook considers a startup ready to leave the Launch stage when these conditions hold:

1. "Growth is repeatable and channel-driven."
2. "The product can handle production workloads."
3. "Operations run without founder bottlenecks."

The first concerns how the company acquires users, the second concerns the product and its infrastructure, and the third concerns how the organization runs day to day. The playbook describes them as three elements of a single exit condition for the stage.